Priya leads a small engineering team that has written several sets of instructions for its AI agent in the Agent Skills format, an open standard. The team is now considering a second agent product, and she doesn't want to rewrite that work. So far she has been searching vendor websites one by one to see which tools can use it.

A quicker starting point is the Client Showcase, a page of the Agent Skills documentation at https://agentskills.io/clients. It lists agent products that support the Agent Skills format, which is the question she is trying to answer. Priya opens that address, looks for the products on her shortlist, and scans the rest of the page for candidates she hadn't considered.